With a commitment in place, Priority Tier is the default for an organization's Claude Messages API requests. No opt-in is required, because the `service_tier` parameter defaults to `"auto"`, which uses Priority Tier capacity if available and other capacity if not. The commitment is a prerequisite, and Anthropic no longer sells it; service tiers are legacy. This Python request omits `service_tier` and prints the tier that was assigned:

```python
import anthropic

client = anthropic.Anthropic()

message = client.messages.create(
    model="claude-opus-4-8",
    max_tokens=1024,
    messages=[{"role": "user", "content": "Hello, Claude!"}],
)
print(message.usage.service_tier)
```